**Q: Will a `/fork` copy edit the same files I'm working on? One of my projects isn't even in git.**

Claude Code's `/fork` copies your conversation into a background session while agent view (research preview) is on. Except when that copy edits in place, Claude Code instructs it to create a worktree of its own, meaning a separate checkout, before making code changes.

Your non-git project follows a narrower rule. Outside a git repository, only a copy moved out of a hook-created worktree gets the instruction. If you have no `WorktreeCreate` hook, the copy edits in place, so it changes the files in that directory directly. Keep that in mind before giving the copy a task that touches files you're also changing.